**Testing status of a new OAuth app in the Claude Console**

Testing is the status that every newly created Linked billing app has in the Claude Console. Linked billing, part of the Claude Platform OAuth beta, lets customers pay for a product's Claude usage through their own Claude organization. While the app is in testing, its developer can try linking with the production app and its test users. Registering a separate app just for testing is also allowed. In that case the two apps stay independent: each has its own connections, test users, status, and operator service account.